Anthropic's webinar "Controlling Cost and Maximizing Value: Guidance for Enterprise Admins" walks through a lightweight setup for Claude Enterprise. According to Anthropic, one admin can turn it on the same day to keep spend visible and within the limits the organization sets. The setup has five parts: model defaults, spend limits and threshold alerts, per-teammate spend visibility, natural language cost answers from Analytics Chat, and usage and cost reporting through the Analytics API.